An administrator who wants to revoke or edit a member's sharing of a personal plugin will find no write endpoint for it in the Claude Enterprise Plugins API. These records are read-only there, and they exist for member-owned plugins alone, never for organization-owned ones. Whether a listed record has any effect depends on claude.ai, where that kind of sharing must be turned on for the organization. The API calls these records plugin shares.